Claude via AWS AI Factories ties model availability to AWS Regions. Anthropic said that new Claude models will be available in a customer's AI Factory, the dedicated deployment AWS operates in the customer's data center, when those models launch in AWS Regions. They will come with the same Amazon Bedrock capabilities and APIs, Bedrock being the service through which Claude is served in the AI Factory.